Reassigning an existing user profile from one customer to another is not permitted in Enterprise Frontier Safeguards (EFS) onboarding, and each customer needs a profile of their own. Edits for the same customer are discouraged too: the profile shouldn't change, and a platform that has to change it waits so that no 30-day period contains more than one change. The ban on reuse follows from the scope of the eligibility mark, which extends to a single customer.